Back from a coffee break, a backend developer finds that Claude Code, running in her terminal, was stopped from running a command she wanted. She would like to read exactly what was attempted and then wave it through.

Claude Code's auto mode replaces routine permission prompts with a classifier that blocks calls it judges unsafe. In the terminal, a blocked action can be approved from the **Recently blocked** tab of the permissions dialog:

1. Run `/permissions` in the session and select the **Recently blocked** tab.
2. Highlight the action's row and read its command or input below the list.
3. Press `r` to approve the action and let Claude retry it.
4. Press `Esc` to close the dialog, which applies the approval.

The approval adds no permission rule, and in auto mode the retried action is checked again, so it can be blocked again.